Just before committing on his feature branch of the Anthropic SDK for Python, Rafael, a platform engineer, spots a modified file in the repository root that has nothing to do with his feature. He wonders whether to include it with the rest.

The file is `.stats.yml`, and the CLAUDE.md guide in `anthropics/anthropic-sdk-python` says not to commit it, or other generator-owned files, from a feature branch. Most of the SDK is generated from the OpenAPI spec, and generator-owned files are ones the code generator rewrites. The guide counts `.github/workflows` among them as well.

The reason is conflicts: a committed change to such a file conflicts with the next codegen push, when new generator output arrives. Rafael leaves `.stats.yml` out of the commit and includes only the files that belong to his feature.